**Q: How are the steps of the clinical-trial-protocol-skill organized on disk?**

Each step of the clinical-trial-protocol-skill, from Anthropic's anthropics/healthcare repository, is an independent skill, called a subskill, with its own markdown file in the `references/` directory. There are six, numbered to match Steps 0 through 5:

```
references/
├── 00-initialize-intervention.md
├── 01-research-protocols.md
├── 02-protocol-foundation.md
├── 03-protocol-intervention.md
├── 04-protocol-operations.md
└── 05-generate-document.md
```

The first file collects device or drug information, and the second covers clinical trials research and FDA guidance. Files 02, 03 and 04 handle protocol sections 1-6, 7-8 and 9-12 respectively. The last, `05-generate-document.md`, is for NIH protocol generation.